Check the target version before typing rollback commands for self-hosted Claude Managed Agents, because they need the names that release uses. Going back to 0.15.0 or anything older on Docker Compose, refer to the server's service as `cma-onprem` where later releases say `cma-server`. Going back to 0.14.0 or older, there's a second substitution: in place of `cma-server-admin`, run `cma-onprem-admin`.